A file can carry a Microsoft Purview sensitivity label, such as Confidential, even though Anthropic's Compliance API says nothing about it. This happens when the upload predates labels being on, when the organization is one that doesn't receive labels, or when the file was added in certain ways. Anthropic has no recorded answer in those cases. The response signals that by omitting `purview_sensitivity_labels` or setting it to `null`, so an export built on this Claude Enterprise beta should record such files as unknown instead of unlabeled.